**`CLAUDE_CODE_PACKAGE_MANAGER_AUTO_UPDATE`**

`CLAUDE_CODE_PACKAGE_MANAGER_AUTO_UPDATE`, set to `1`, makes Claude Code run the upgrade command for a Homebrew or WinGet installation. When a new version is available, the upgrade runs in the background, and a restart prompt appears on success. Only the Claude Code package is upgraded; other installed software is unaffected. On WinGet the upgrade may fail while Claude Code is running because Windows locks the executable, and Claude Code then shows the manual command. apt, dnf, and apk still require manual upgrades because those commands need elevated privileges.